**Q: How do I set up the SDK's client-side fallback for Fable 5 in Python, and will later turns bounce back to Fable?**

Configure the refusal-fallback middleware once on the client with your fallback model list, create a `BetaFallbackState`, and call `client.beta.messages` as usual. The middleware manages the fallback content blocks in conversation history for you. It also records the model that accepted the turn in `BetaFallbackState`, so follow-up turns stay pinned to that model instead of returning to Claude Fable 5. Reuse the same state object across turns.

```python
from anthropic import Anthropic, BetaFallbackState, BetaRefusalFallbackMiddleware

client = Anthropic(
    middleware=[BetaRefusalFallbackMiddleware([{"model": "claude-opus-4-8"}])],
)
state = BetaFallbackState()

with state:
    message = client.beta.messages.create(
        model="claude-fable-5",
        max_tokens=1024,
        messages=[{"role": "user", "content": "Hello, Claude"}],
    )
print(message.model)
```